**The 7–14 day cease-and-desist deadline**

A short compliance window, often 7–14 days, marks the firmest letter that `/ip-legal:cease-desist --send` is instructed to produce. Such a letter spells out what may follow non-compliance: litigation, statutory damages, fees and injunctive relief. It makes no move to soften the demand with settlement language. In the ip-legal plugin of Anthropic's claude-for-legal repository, this combination is what the skill applies when the enforcement posture in effect is "aggressive".